A sales operations manager at a subscription bookkeeping service keeps hearing colleagues quote "our rate" with wildly different figures. One means website visitors who register; another means trial users who pay.

Both are conversion rates, as defined by the metrics-review skill in Anthropic's product-management plugin (knowledge-work-plugins repository): the percentage of users who move from one stage to the next. The figure depends on which two stages are being measured, so the skill lists the common conversion funnels separately. They are visitor to signup, signup to activation (the key value moment), free to paid (trial conversion), trial to paid subscription, and monthly to annual plan. The manager can ask each colleague to name the pair of stages behind the number, so that a visitor-to-signup figure is never compared with a trial-to-paid one.